**Q: My grouped bar chart has a lot of series, and color is the only thing that tells them apart. Claude sometimes gets the answers wrong. Is there anything I can do in the prompt?**

Yes: ask Claude to first identify the colors in the graph using HEX codes, the hexadecimal notation for colors, and only then answer your question. According to the Claude Cookbook recipe on charts, graphs and slide decks (March 3, 2024), whose examples run `claude-sonnet-5-5` through the Claude API, Claude occasionally struggles with charts that depend on many colors to convey information, and grouped bar charts with many groups are the named example. The HEX step can boost accuracy. A prompt could read: "First identify the colors in this graph using HEX codes. Then tell me which group is largest in each year."